After Claude Cowork compares a signed vendor contract with its renewal proposal, the results land beside the originals: the redline table of changes and the negotiation brief are saved in the same place as the inputs. For this to work, the user first gathers both contracts, a usage export, and comparable quotes in a single location and sets it as the working folder, for example `Procurement / Northwind-renewal-2026`.